**Checking who owns shared dashboards and who can see them**

An admin on a Claude Team or Enterprise plan may want a full view of the dashboards and other Claude Data artifacts that people have shared, including the owner and visibility of each one. That view is in Organization settings > Artifacts: go to Published artifacts and filter Type to Data.